# How to describe a remote MCP server for the MCP Registry

A remote Model Context Protocol (MCP) server is one that clients reach at a URL. The MCP Registry lists such servers through the `remotes` property of `server.json`, the file that describes a server when it is published. The Registry is currently in preview, so breaking changes or data resets may happen before general availability. Problems can be reported at https://github.com/modelcontextprotocol/registry/issues.

**1. Make the endpoint public.** A remote server MUST be publicly accessible at the URL that its listing gives.

**2. Write `server.json`.** This minimal file publishes one remote endpoint:

```json
{
  "$schema": "https://static.modelcontextprotocol.io/schemas/2025-12-11/server.schema.json",
  "name": "com.example/acme-analytics",
  "title": "ACME Analytics",
  "description": "Real-time business intelligence and reporting platform",
  "version": "2.0.0",
  "remotes": [
    {
      "type": "streamable-http",
      "url": "https://analytics.example.com/mcp"
    }
  ]
}
```

`remotes` is an array, and every entry in it carries a `type` and a `url`.

**3. Choose the transport.** The `type` property names the transport and takes either `"streamable-http"` or `"sse"`. Use `"streamable-http"`, since remote servers should run on Streamable HTTP. The SSE transport is deprecated, and an `"sse"` remote belongs in the file only when existing clients still depend on it.

**4. Leave out `packages` when there is no package.** A server that declares only `remotes` needs no `packages` entry. Package ownership verification therefore does not apply to it, and the file above is complete without one.